Maximum native image resolution is a property of every Claude model, stated as two numbers: a long-edge limit in pixels and a limit on visual tokens (28×28-pixel patches). Exceeding either number is enough to trigger a resize. Claude then scales the image to the largest size that fits the limits of the model's resolution tier while keeping the aspect ratio, and this caps the token cost. One exception applies: screenshots and zoom images returned to the computer use and browser use toolsets are rejected with a validation error when oversized, with no downscaling.